A game studio's tools programmer posts a webhook after every tool call so a dashboard stays current. Her agent now pauses after each call until the post completes.

The pause is the Claude Agent SDK's default: the agent waits for a hook, a callback that runs on an agent event, to return before proceeding. When a hook only performs a side effect and doesn't need to influence the agent, it can return an async output, which tells the agent to continue immediately. In TypeScript the callback returns `async: true`. In Python the field is `async_`, to avoid the reserved keyword, so it returns `{"async_": True}`.

Async outputs can't block, modify, or inject context into the operation, since the agent has already moved on. They are only for side effects like logging, metrics, webhooks, or notifications. Her webhook qualifies, but a check that denies tool calls has to stay synchronous.